**`context: fork` needs an explicit task**

`context: fork` sends a Claude Code skill's content to a new subagent as its prompt, so it only makes sense for skills with explicit instructions. A skill made up of guidelines such as "use these API conventions", with no task, leaves the subagent without an actionable prompt, and it returns without meaningful output. This skill gives the subagent something to do:

```yaml
---
name: deep-research
description: Research a topic thoroughly
context: fork
agent: Explore
---

Research $ARGUMENTS thoroughly:

1. Find relevant files using Glob and Grep
2. Read and analyze the code
3. Summarize findings with specific file references
```